**Calling Amazon Bedrock from Office with no intermediary**

To have Claude's Office add-ins reach Amazon Bedrock with nothing in between, an organization sets up AWS to accept Microsoft Entra ID tokens, since Entra ID is how the add-in authenticates. That means configuring an IAM OIDC identity provider and a role that trust those tokens. The AWS account must also have Claude model access turned on in the region being targeted, and that region cannot be an AWS GovCloud (US) region. Claude for M365 calls this connection path Bedrock direct.